**Q: When discover-brand finds no formal guidelines, it only adjusts the category trust weights and leaves the factor scores alone, right?**

That's mistaken. When no AUTHORITATIVE sources (official brand documentation) exist, the discover-brand skill in Tribe AI's Brand Voice plugin for Claude Cowork also raises two scores on the explicitness factor, which measures whether material defines brand voice outright or merely demonstrates it. "Inferred from conversational patterns" goes from 0.2 to 0.5, and "Implicit patterns in templates or examples" goes from 0.4 to 0.6. The stated reason is that conversational patterns carry more prescriptive weight when nothing authoritative is available. The other explicitness scores, 1.0 for explicit brand instructions and 0.7 for documented tone guidelines, are unchanged.